"Will this draft look like the ones we already have on file, or like something off a template site?" asks the general counsel of a small software firm, who has approved dozens of assessments in the same layout.

The pia-generation skill in Anthropic's claude-for-legal privacy-legal plugin addresses this directly. If the structure of the seed Privacy Impact Assessment (PIA), the sample the team supplied at setup, is in the plugin's config CLAUDE.md, Claude is told to use it. The stated point is that the new PIA looks like the other PIAs this team produces and not like a generic one.

The same file holds the team's house trigger, its own rule for when a PIA gets written. The skill notes that this may not match regulatory DPIA triggers, the ones that make an assessment mandatory: some teams do a PIA for everything, while others do one only for high-risk processing.